**The `weather` entry for `weather-all.jar` in Claude for Desktop**

The `weather` entry in `claude_desktop_config.json` connects the shadow JAR of the Kotlin Model Context Protocol (MCP) weather server to Claude for Desktop. It sets `command` to `java` and passes `-jar` plus the absolute path of `weather-all.jar` in `args`. On macOS or Linux the configuration looks like this:

```json
{
  "mcpServers": {
    "weather": {
      "command": "java",
      "args": [
        "-jar",
        "/ABSOLUTE/PATH/TO/PARENT/FOLDER/weather/build/libs/weather-all.jar"
      ]
    }
  }
}
```

On Windows the path is written with escaped backslashes: `"C:\\PATH\\TO\\PARENT\\FOLDER\\weather\\build\\libs\\weather-all.jar"`.